**Q: In the Foundry workflow for the Claude Code GitHub Action, nothing passes a key from `azure/login` to Claude. How does it authenticate, and can I put any Claude model after `--model`?**

The handoff is implicit. The `azure/login` step signs in with the workflow's OpenID Connect (OIDC) token, which GitHub issues when the workflow has the `id-token: write` permission. Claude Code then picks up the resulting credentials through the Azure default credential chain.

The model is not a free choice. The ID you pass with `--model` has to match a Claude deployment in your Microsoft Foundry resource. For example, this setting fits a resource with a matching `claude-sonnet-5` deployment:

```yaml
use_foundry: "true"
claude_args: '--model claude-sonnet-5'
```